**Q: Do I have to say "idea generation" word for word to get that skill in anthropics/financial-services going, or would something looser like "pitch me something" work?**

Looser wording works. The idea-generation skill in Anthropic's anthropics/financial-services repository lists seven trigger phrases in its description: "idea generation", "stock screen", "find ideas", "what looks interesting", "screen for", "new ideas" and "pitch me something". The skill's own name is therefore only one of several ways to call on it. The description also names the situations that the skill is meant for: looking for new ideas, running screens, or conducting thematic sweeps, which are searches for the companies that benefit from a given investment theme.